`reg-gap-analysis`, a skill in the AI Governance plugin of Anthropic's claude-for-legal repository, keeps a provenance tag on every citation in a gap analysis. A citation retrieved by a tool retains that tool's tag: `[Westlaw]`, `[EUR-Lex]`, `[regulator site]` or the MCP tool name. Web-search citations remain `[web search — verify]`, and ones the user supplied remain `[user provided]`. The tags are never to be stripped or collapsed. The skill's rationale is that tiering surfaces the real verification work, since "a reader who verifies everything verifies nothing."